The `limit` query parameter sets how many items the List Workspaces endpoint (`GET /v1/organizations/workspaces`, in the Claude API's beta organization API) returns per page. It is an optional number with a default of `20`, a minimum of `1` and a maximum of `1000`. The request below asks for pages of up to 100 Workspaces.

```bash
curl "https://api.anthropic.com/v1/organizations/workspaces?limit=100" \
    -H 'anthropic-version: 2026-10-21' \
    -H "Authorization: Bearer $ANTHROPIC_API_KEY"
```